# Troubleshooting the Claude Tag access setting for Slack

These entries concern the access toggle that controls who in a Slack workspace can use Claude Tag. It is named **Restrict to roles with Claude Tag access** on the Enterprise plan and **Restrict to your organization** on the Team plan.

## I can't find or change the toggle

Look under **Access** on the **Advanced** tab of **Claude's access > Channels > Slack** (claude.ai/admin-settings/claude-tag/channels/slack), and check that you are looking for your plan's label. Changing this toggle requires the Owner role in your Claude organization. Most other controls that restrict where Claude Tag operates need an Owner too, although on Enterprise an Owner can delegate many of them through the **Claude Tag Admin** permission.

## I see a Members dropdown with three options

The dropdown is the earlier form of the setting. The **Access** group keeps showing it while your stored choice fits neither state of the toggle.

* **Enterprise cause:** the organization previously selected **Open to any organization member**, an option now marked deprecated.
* **Team cause:** the organization is still restricted by role from a time when it had an Enterprise plan.

To resolve it, switch to one of the toggle's two states. The dropdown is replaced by the toggle, and the deprecated option isn't offered afterward.

## The toggle is on, but Claude answered a bot

This is expected behavior. The restriction covers the messages people send themselves. When an app, a bot, or a workflow posts a message containing `@Claude`, Claude can still reply to it with the toggle on.